Teachers draft exams in a quiz-writing tool over sessions that last all afternoon. The developer wants old discussion condensed once a session reaches 100,000 input tokens, but also wants control handed back at that moment so the question being revised can be put back exactly as written.

Threshold compaction on the Claude Messages API does both through one edit. The feature is in beta and needs the `compact-2026-01-12` header. In Python, the edit goes in the `edits` list of `context_management`:

```python
context_management={
    "edits": [
        {
            "type": "compact_20260112",
            "trigger": {"type": "input_tokens", "value": 100000},
            "pause_after_compaction": True,
        }
    ]
}
```

`trigger` replaces the default starting point of 150,000 input tokens. `pause_after_compaction` stops the request at the `compaction` block that carries the summary. The tool then places its recent turns after that block and sends another request for Claude's answer.